# Decision guide: one model or an advisor pairing on Claude Managed Agents

In an advisor pairing, an executor model does the task and can consult a second model, the advisor. Anthropic tested pairings on Chartography, a 100-question chart-reading benchmark from Surge AI, using the Managed Agents advisor. The results suggest four questions.

**Is one model at `low` effort good enough?** Running alone at `low`, Claude Opus 5.5 scored 68.7 at about $0.03 USD per chart. Claude Fable 5.1 scored 62.5 at $0.15 USD, and Claude Opus 5 scored 49 at $0.16 USD. For higher accuracy, Fable 5.1 at its default, `high`, averaged 80.0.

**Will the executor consult on most tasks?** If so, price the stronger model alone first. Claude Opus 5 at low effort asked its Fable 5.1 advisor on 88% of tasks and reached 65.0 for $0.47 USD a chart. Fable 5.1 alone at `medium` reached 67.5, a match within noise, and the pairing cost about 1.8 times as much per task.

**Will the executor consult at all?** Claude Opus 5.5 at `low` had a Fable 5.1 advisor available and used it on 1 task of 300. Its three runs scored 59, 63 and 63, while three runs without the advisor scored 70, 68 and 68. Measure the consult rate before counting on any advice.

**Is the gap larger than the noise?** Repeat runs of a configuration differed by up to 10 points. These scores also compare only with one another. Anthropic ran the benchmark with tools and had Claude Sonnet 4.6 grade it, so the numbers do not line up with the published leaderboard or with the Claude Opus 5.5 system card.